**Can I clean up leftover objects in an EFS bucket that's still in use?**

*I tidy our S3 buckets every quarter. The one for Enterprise Frontier Safeguards has stale-looking files under `slab-manifest/` and `media/`. Safe to script a purge?*

Skip that bucket. With customer-owned Amazon S3 storage for Enterprise Frontier Safeguards (EFS, in beta), the objects that Anthropic writes must be left as they are. While a workspace uses the bucket, that covers leftovers too, meaning the objects under `slab/`, `slab-manifest/` and `media/` that no lifecycle rule deletes.

If you can't keep them, contact your Anthropic account team. The exception is when you are deleting the storage destination, Anthropic's record of your bucket. That process has its own steps for clearing remaining `slab/` and `media/` objects after retention ends.